**`canUseTool` and other Claude Code SDK additions**

`canUseTool` is the callback through which the Claude Code SDK gained tool confirmation support in Claude Code 1.0.59, a release that also allowed specifying env for the spawned process. Version 1.0.77 added session support and permission denial tracking to the SDK. Version 1.0.82 added request cancellation and `additionalDirectories`, an option to search custom paths. The SDK was later renamed the Claude Agent SDK in version 2.0.0.